# Monitoring, evaluation, and learning with Claude at Prosper Global

Monitoring, evaluation, and learning (MEL) is the function that measures the effectiveness and outcomes of a program. At the humanitarian organization Prosper Global, Nayid Orozco, who manages the Claude deployment, calls MEL core to understanding whether the organization is improving people's lives. Orozco told Anthropic that the MEL team and the Community Accountability team are the two groups that use Claude most.

A core challenge for the MEL team has been consistency: establishing analytical frameworks that hold not just in one program but across a portfolio of more than 200. Its work with Claude covers several tasks. The team builds and refines logic models, which are key to program and strategy design. It develops indicator frameworks, which set the metrics by which outcomes are measured. It processes datasets and runs statistical analysis in real time. Finally, it turns messy source material into program evidence summaries, often across English, Spanish, and French, ready for donor reporting and data-driven decision making.

One advisor watched Claude work through an entire indicator framework made up of an impact statement, four outcomes, and fourteen outputs, and described it as a genuine thought partner rather than just a formatter. That label came up repeatedly. Asked what was unexpected in the staff response, Orozco said the biggest surprise was how often people dropped the phrase "productivity tool" and began saying "thought partner" instead.

On the research side, Prosper Global reported that a design estimated at roughly 280 hours was finished in about 20. Orozco added that beyond the time saved, teams can now go significantly deeper in analysis and modeling than they could before.